A Claude API request can fail with a 400 because it still carries a sampling setting that the target model has dropped. On Opus 4.7, Opus 4.8, Fable 5/5.1/5.2, Claude Opus 5, Claude Opus 5.5, Claude Sonnet 5.6 and Claude Opus 5.6, the fields to look for are `temperature`, `top_p` and `top_k`. Any one of them causes the rejection, so strip it out. Claude Sonnet 5.6 is slightly more lenient on API versions earlier than `2026-10-21`, where a default value can pass.

This fragment is rejected:

```json
{"model": "claude-opus-5-5", "temperature": 0.5}
```